# Why a BAA doesn't extend to Enterprise Frontier Safeguards

A Business Associate Agreement (BAA) with Anthropic might seem to permit protected health information (PHI) everywhere on Claude Platform. Enterprise Frontier Safeguards (EFS), currently in beta, sits outside it. EFS is not a HIPAA-eligible service, the BAA doesn't cover it, and PHI must not be sent to any workspace that uses it. On Claude Platform, accepting the EFS terms gives access only to organizations that don't process PHI, and holding a BAA leaves that rule unchanged.

The confirmation happens in the Verification Portal (portal.anthropic.com), where a customer states which organizations don't process PHI. It is usually part of creating or linking an organization there, and Anthropic keeps what is called the no-PHI record. The record's reach is the whole organization. Moving PHI into a workspace that has EFS off doesn't satisfy it; those workloads have to run in another organization, one that doesn't get EFS.

Two further consequences follow. An organization with the record can't turn on HIPAA readiness. And the customer can't delete the record: only Anthropic support can, and doing so can end the organization's access to EFS and cause its API requests to fail.

The BAA also affects where EFS is offered. HIPAA readiness needs a BAA with Anthropic, and with one, EFS is not currently available on Claude Models on Google Cloud (Google managed) or on Amazon Bedrock. A customer that already uses EFS on either should ask its Anthropic account team first and turn on HIPAA readiness only afterward.